**Summarize at 100,000 tokens, then hand control back**

An application built on the Anthropic Python SDK wants two things: an automatic summary when the prompt reaches 100,000 input tokens, and a chance to put its newest messages back before Claude answers. One dictionary in `context_management["edits"]` expresses both. It is the beta threshold compaction edit, `compact_20260112`, given an `input_tokens` trigger of `100000` and `"pause_after_compaction": True`.

```python
response = client.beta.messages.create(
    betas=["compact-2026-01-12"],
    model="claude-opus-5-6",
    max_tokens=16000,
    messages=messages,
    context_management={"edits": [{
        "type": "compact_20260112",
        "trigger": {"type": "input_tokens", "value": 100000},
        "pause_after_compaction": True,
    }]},
)
```